**`/copy` in Claude Code**

`/copy [N]` copies the last assistant response in Claude Code to the clipboard. A number `N` selects the Nth-latest response, so `/copy 2` copies the second-to-last. When code blocks or blockquotes are present, an interactive picker lets you select individual blocks or the full response. Pressing `w` in the picker writes the selection to a file instead of the clipboard, which is useful over SSH.